OKX-Global-ATK-Simple, the Claude marketplace plugin offering read-only access to the OKX crypto exchange, lists three tools with the `dca_` prefix: `dca_get_order_details`, `dca_get_orders` and `dca_get_sub_orders`. It also lists four tools with the `dcd_` prefix: `dcd_get_currency_pairs`, `dcd_get_order_state`, `dcd_get_orders` and `dcd_get_products`.